Once every untested combination of model and effort level is projected to cost at least as much as the current best configuration, and the trigger for extending the exploration has not fired, a Claude cost-reduction search has its result for this stage: keep the incumbent. These two checks end the exploration on their own. This built-in ending belongs to the model×effort walk, in which each model-and-effort pairing is called a cell and is measured on the app's eval.